**`cache_read_input_tokens`**

`cache_read_input_tokens` is a usage field in a Claude API response that shows how many tokens were read from the prompt cache. Checking it confirms a cache hit, meaning a call that reused an existing cache entry instead of processing those tokens again. In Python, with `response` returned by `client.messages.create(...)`, the value can be printed as follows:

```python
print(f"Cache read tokens: {getattr(response.usage, 'cache_read_input_tokens', 0)}")
```